User OAuth, the Zoom OAuth flow meant for SaaS apps and using the `authorization_code` grant, is the only one of Zoom's four flows that requires a redirect URI. The Zoom plugin's OAuth flows guide in Anthropic's knowledge-work-plugins repository marks the redirect URI as "Not needed" for the other three: Server-to-Server (S2S) OAuth, Device Flow and the Chatbot flow.